# Design note: the final summary as the home for everything outside the task

A coding agent on Claude Fable 5.1 notices things while it works: an old bug, a slow loop, a requirement that can be read two ways. Our design sends those observations to the agent's closing summary and keeps them out of the commit. It follows Anthropic's suggested scope instruction for Claude Fable 5.1, which substantially cuts unrequested additions and committed test code without a measurable change in task success.

| What the agent encounters | Goes in the commit | Goes in the summary |
|---|---|---|
| Behavior the task asks for | All of it, complete | |
| Pre-existing bug, performance concern, or unmentioned behavior | Only if the requested behavior cannot work otherwise | A follow-up item |
| Ambiguous wording | The one reading best supported by the wording and surrounding code | The assumption made |
| Other possible readings | Nothing | |
| Scratch scripts and quick checks | Not as permanent test files | |

**Tests.** Verification is unrestricted: the model can check its work any way it likes and discard the scripts afterward. Committing tests has two permitted triggers. Either the task asks for tests, or the repository already keeps tests for this kind of change. In both cases the size should resemble neighboring test files, which means roughly one focused test per stated behavior.

**Guarding against under-delivery.** A prompt about leaving things out must not shrink the requested work, so we keep the instruction's final sentence intact:

```text
This is about extras only: implement every behavior the task asks for, completely.
```

**Reviewer workflow.** Reviewers read the stated assumption first. If Claude Fable 5.1 chose the wrong reading, only one implementation needs redoing, because alternatives were never built. Follow-up items become separate tickets that a person decides whether to schedule.